**Q: Our company signs in through Okta, and I was told an MCP server still needs custom workarounds to connect to it, even on the 2026-07-28 spec. True?**

According to Anthropic, that is mistaken for MCP 2026-07-28, the Model Context Protocol (MCP) spec released on July 28, 2026. One of the release's main changes is auth hardening, which aligns MCP authorization with production OAuth 2.0 and OIDC deployments. Because of that alignment, Anthropic says, MCP servers connect to enterprise identity systems like Entra or Okta without workarounds. Okta is one of the two systems that Anthropic named as examples, with Entra as the other.